Backfill is the name for a pass through older records in the Claude Compliance API Activity Feed, driven by `has_more` and `last_id`. The loop begins at a saved cursor and leaves `after_id` off when none exists. Each page's `data` is stored first, and the cursor moves only if `last_id` is non-null. The cursor is saved once, after the loop exits.

```text
cursor = stored_cursor
loop:
  if cursor is not null:
    page = GET /v1/compliance/activities?after_id={cursor}&limit=100
  else:
    page = GET /v1/compliance/activities?limit=100
  store(page.data)
  if page.last_id is not null:
    cursor = page.last_id
  if not page.has_more: break
persist(cursor)
```